`tseslint.config([...])` is the default export in the type-aware ESLint configuration shown by the React + TypeScript + Vite template README of anthropics/riv2025-long-horizon-coding-agent-demo, Anthropic's archived re:Invent 2025 demo. Its array begins with `globalIgnores(['dist'])`, followed by a block that applies to `.ts` and `.tsx` files. Under `languageOptions.parserOptions`, `project` lists two tsconfig files and `tsconfigRootDir` is set to `import.meta.dirname`.

```js
export default tseslint.config([
  globalIgnores(['dist']),
  {
    files: ['**/*.{ts,tsx}'],
    extends: [
      ...tseslint.configs.recommendedTypeChecked,
    ],
    languageOptions: {
      parserOptions: {
        project: ['./tsconfig.node.json', './tsconfig.app.json'],
        tsconfigRootDir: import.meta.dirname,
      },
    },
  },
])
```